An operations lead at a growing design agency wants live call-quality data from Zoom and asks whether the agency's current account is enough or whether something must be bought or built first.

The feature is Zoom QSS (Quality of Service Subscription), and the QSS monitoring use case in the partner-built Zoom plugin for Claude lists its prerequisites. The account must be a Business or Enterprise Zoom account. QSS is an add-on, so the QSS add-on subscription is needed as well; it is added by contacting Zoom sales. A webhook endpoint has to be configured, since QSS data arrives as webhook events. A fourth item, an internal dashboard system, is marked as recommended, not required. The lead therefore checks the account tier, the add-on and the endpoint first.